A florist-delivery marketplace pinned its PHP dependencies long enough ago that nobody remembers the versions. A developer now needs a cron job that walks the full membership of the company's Anthropic organization, and the current code only ever logs the first batch of people.

The job uses the Admin API, Claude Platform's interface for managing the organization, through the PHP SDK. A list result offers two ways to read members, and only one continues past the first page:

```php
$users = $client->beta->organization->users->list(limit: 10);

$users->getItems();        // the items of one page
$users->pagingEachItem();  // auto-pages through the list
```

The existing code called `->getItems()`, which explains the short log. Switching to `->pagingEachItem()` fixes it, with one condition: that method requires PHP SDK version 0.55.0 or later. The developer should check the pinned version first and upgrade if it is older.